**Link in my HTML preview does nothing when I click it**

*The file is in a folder on my laptop, and a script builds the URL on click. No error, no browser. Broken?*

That is how the preview works. In the Claude Desktop preview of an HTML file that Claude wrote, when the file is in a folder on your computer, a link does nothing if the text of the file doesn't contain its address. A script that makes the address when you click is an example of this case.

For the link to work, its address needs to appear in the file's text. Claude Desktop then opens the website in your browser, asking first for some links. This describes the latest version and also applies to organizations that deploy it with their own model provider.